**Q: My school has already adopted a curriculum. Am I right that the k12-teacher-skills rubrics expect generated materials to fit it rather than go their own way?**

Yes. Curriculum coherence is one of the pedagogical commitments threaded through the Pedagogy (P) criteria in the evaluation rubrics of Anthropic's k12-teacher-skills repository. The commitment says the skills should help teachers work within their adopted curriculum. It also sets a specific expectation: when a teacher uses a high-quality instructional material (HQIM), outputs should be coherent with that curriculum's design logic. These rubrics were developed jointly by Learning Commons and Anthropic to score the classroom materials that the repository's skills generate.